Bash tool overhead on the Claude API is a fixed number of input tokens for the tool's definition, and the number varies by model generation. Claude 4.6 and earlier models add 244 tokens. Claude 4.7 and later models, together with Claude Mythos Preview, add 325 tokens. This overhead does not replace the tool use system prompt, the per-model prompt that the API includes automatically whenever any tool is present; the two are added together.